**Can I translate a whole document with DeepL without leaving Claude, or only short snippets?**

Whole documents are covered. The DeepL plugin, listed in the Claude marketplace at claude.com/marketplace/plugins/deepl, translates both text and entire documents, and it does so from within a Claude chat. The language range given on its page is 100+ languages. DeepL's listing describes the plugin with the line "DeepL brings high-accuracy translation into Claude," so the accuracy claim is the listing's own description of the product. The marketplace page carries an "Add to Claude" button, and its tagline reads "Translate text and documents across 100+ languages, with your preferred styles applied."